Asked to put the whole path from agent idea to live system on one slide, a manufacturer's chief of staff needs an outline she can show the leadership team. The methodology that Anthropic's forward deployed engineering (FDE) team published on December 7, 2026, in "How Anthropic's engineers turn ideas into AI agents" supplies one. It has five phases and 13 steps. Phase 1 is Prioritize the use case, Phase 2 is Discover and design, Phase 3 is Build, evaluate, and prove it in production, Phase 4 is Go live, and Phase 5 is Sustain. The steps form a build loop: a use case moves through it and out to Sustain. When the manufacturer picks its second project, that new use case starts again at Step 1 on the same platform.